Major credit cards are the accepted form of payment for standard Claude API accounts. Anthropic takes all payments in USD. Account holders buy credits, $5 USD or more per purchase, and manage their payment methods on the Billing page in the Claude Console, at `platform.claude.com/spending/billing`. Invoicing and other payment methods are something enterprise customers can arrange.